Quartr is a financial data plugin in the Claude marketplace that, according to its listing, gives access to material from public companies across 65+ markets. The listing names six kinds of content: earnings calls (both live and historical), transcripts with speaker identification, slide presentations, filings, reports and event summaries. The market count and the content types are as Quartr states them.